**Q: We update our agent's instruction files about once a week. Our tables change more often than that, but is a little lag really a problem?**

Anthropic's data team, describing its Claude Tag analytics agent in August 2026, advised refreshing skill files (the agent's markdown instructions) as often as the data models. Those models can change several times a day: a column gets renamed, a metric definition is corrected, a table is deprecated. With last Tuesday's skill, the team wrote, Claude "gives last Tuesday's wrong answer with full confidence." The team called this especially damaging in Slack, where a user may get only a data point or two, without a dashboard's trend lines or related metrics for a "sniff test." Someone who doesn't look at that data regularly is likely to accept the wrong answer.